A medical writer keeps letting his one-paragraph account of a study grow to half a page, and colleagues still say it never states what the team expects to find. The clinical-trial-protocol skill from Anthropic's anthropics/healthcare repository limits this passage and fixes its contents. In the Synopsis, the protocol's summary table in Section 1.1, Claude is told to write the Study Description row as a summary of 3-5 sentences. Those sentences cover six things: the study purpose, the population, the intervention or interventions, the comparator if one applies, the primary outcome and a hypothesis statement. A study with no comparator can leave that item out, while the hypothesis statement, the piece his drafts lacked, is listed without any such condition.